A scientist looking for the public AI test nearest to their research can request its link, its scope, a sample task and its gaps in one message to Claude: "Which public AI benchmark is closest to my work? Give me the link. Tell me what it tests, describe one task without copying it, and list the parts of my work that it does not test." Learners send this prompt in their course chat during Claude Academy's AI Fluency for Scientists (beta).